**Credential inventory for a linked-billing back end**

A server that manages customers for a Claude Platform OAuth app (Beta Service; details can change) may hold three separate credentials. This inventory lists where each comes from, what it opens and how to handle it.

**1. Operator service account access token**
- *Origin:* the app's workload obtains it through Workload Identity Federation. The federation rule needs the `workspace:developer` scope, which rules have by default.
- *Opens:* the link-status lookup, `GET /v1/user_profiles/{id}`, and the unlink endpoint.
- *Handling:* the cURL sample reads it from `ANTHROPIC_AUTH_TOKEN`. Keep that variable out of shared environment configuration and set it only where cURL runs. An Anthropic SDK or CLI process that finds it would use it instead of federation.

**2. The app's client authentication**
- *Form in Anthropic's samples:* a client assertion, which is a JWT issued for the app's **Expected audience**.
- *Opens:* unlinking through `auth.claude.com`.
- *Handling:* `CLIENT_ASSERTION_FILE` holds the name of a file, and the assertion is that file's content. The alternative is to paste the JWT where a sample says `YOUR_CLIENT_ASSERTION_JWT`.

**3. Admin API credential**
- *Opens:* reading customers' usage from the back end.
- *Alternative:* a team that only needs to look at usage can open the User profiles page in the Claude Console at https://platform.claude.com/customers/user-profiles.

Items 1 and 2 overlap in one respect: both can end a customer's link. They do it by different routes, and each route has its own credential. The federated token goes with the unlink endpoint, and the client authentication goes with `auth.claude.com`. When reviewing an unlink job, first identify which route it calls and then confirm that it loads the credential listed for that route.